An editor at a recipe website keeps a house style guide that her agent consults. She has been adding "please do not change these files" to every prompt, worried that the agent might alter the guide while working.

When the guide lives in a memory store attached to a Claude Managed Agents session (beta API), the `access` mode is the right control. It has two values. `read_write` is the default, so a store attached without a chosen mode gets it. `read_only` mounts the store as a read-only filesystem, which fits reference material like hers.

Stores are attached through the `resources` parameter of Create Session (`POST /v1/sessions`). Her developer can confirm the mode on the store's entry in the returned session's `resources` array, shown here as an excerpt:

```json
{
  "type": "memory_store",
  "memory_store_id": "memstore_style_guide",
  "access": "read_only"
}
```